**`VideoRenderElement_NORMAL`**

`VideoRenderElement_NORMAL` is the Custom UI element type in the Zoom Meeting SDK for Windows that shows a single, specific participant's video. The app must bind it to that person with `Subscribe(userId)`, and it sets the resolution with `SetResolution()`. This example from the partner-built Zoom plugin in anthropics/knowledge-work-plugins creates one in the video container `pContainer` and uses `VideoRenderResolution_360p`:

```cpp
IVideoRenderElement* pElement = nullptr;
pContainer->CreateVideoElement(&pElement, VideoRenderElement_NORMAL);
INormalVideoRenderElement* pNormal = dynamic_cast<INormalVideoRenderElement*>(pElement);
pNormal->Subscribe(userId);
pNormal->SetResolution(VideoRenderResolution_360p);
pNormal->SetPos(rect);
pNormal->Show();
```